**An SSH failure reported as "it's broken"**

Priya staffs the help desk at an engineering firm. A colleague messages her that Claude Desktop won't connect to his remote build machine, and he gives no other details.

He is using an SSH remote session, in which Claude Desktop connects to a remote host over SSH. When such a session fails, the app shows an error card. Priya should ask him for the card's exact title, or for the text that appears when he selects **View details** on the card. Either one is what she looks up to find the cause and the fix, for anything from connection and sign-in failures to setup on the host.

If his wording doesn't match what she finds, she should consider his app version, because earlier versions of Claude Desktop can word a message differently.